**Do the schema rules on property order and compilation hold for Claude Sonnet 4.6?**

*I've read Anthropic's "Structured outputs schema rules" page and assumed all of it applied to Claude Sonnet 4.6.*

Parts of it don't. The order of properties given under "Property ordering" and the "Schema compilation" topic describe only models later than Claude 5.5. The 429 error is the exception, since it applies to all models, Claude Sonnet 4.6 included. On Claude Sonnet 4.6, Claude Mythos Preview and other models numbered 5.5 or lower, Claude writes properties in the order your schema lists them, required or optional. For these models, the Claude API compiles each schema into a grammar and caches it for 24 hours from last use.